**Troubleshooting: the thinking pane in a streamed Claude API response is blank or late**

This entry covers a TypeScript application that streams from the Claude API and shows the model's thinking separately from its answer.

**Symptom 1: thinking text is empty.** Check the `display` field inside `thinking`. For Claude Fable 5/5.1/5.2, Mythos 5/5.1/5.2, Opus 4.7+ and Sonnet 5+, `display` defaults to omitted, so there is no thinking text to print until the request opts in. Add the field:

```typescript
const stream = client.messages.stream({
  model: "claude-opus-5-6",
  max_tokens: 64000,
  thinking: { type: "adaptive", display: "summarized" },
  messages: [{ role: "user", content: "Analyze this problem" }],
});
```

**Symptom 2: summaries are enabled, yet nothing prints.** Look at which delta the handler reads. Increments of content arrive as `content_block_delta` events, sorted by `event.delta.type`. Reasoning comes as `thinking_delta` and sits in `event.delta.thinking`. The answer comes as `text_delta` and sits in `event.delta.text`. A handler written only for `text_delta` skips the reasoning.

```typescript
for await (const event of stream) {
  if (event.type === "content_block_delta") {
    switch (event.delta.type) {
      case "thinking_delta":
        process.stdout.write(event.delta.thinking);
        break;
      case "text_delta":
        process.stdout.write(event.delta.text);
        break;
    }
  }
}
```

**Symptom 3: the summary appears only after a wait.** On Claude Opus 5.6 and Claude Sonnet 5.6 this is expected: a summary is delivered only once its thinking block has finished. The handler is not at fault.

**Symptom 4: an attempted fix returns a 400.** Adding `budget_tokens` or setting thinking to `disabled` is rejected by Claude Opus 5.6, Claude Sonnet 5.6 and Claude Opus 5.5, which allow adaptive thinking and nothing else. Restore `type: "adaptive"`.